**Q: Where do I find the setup wizard in Claude for Government? I signed in and I don't see anything about setup.**

Look at the top of the tenant admin pages. As long as the required setup steps for your Claude for Government tenant are unfinished, a **Resume setup** banner appears there, and its button opens the tenant setup wizard.

If you see no banner and setup is still incomplete, you may have landed in a view other than the tenant view. Use the links in the page footer to reach the tenant view, and the banner will be at the top of the tenant admin pages.